Zoom's Conversation Archives API archives conversations held in the AI Companion panel. The AI Companion Integration guide of the partner-built Zoom plugin (anthropics/knowledge-work-plugins) marks it as new in September 2025. Archives are fetched per user from `https://api.zoom.us/v2/users/{userId}/conversation_archive`, with an access token sent in an `Authorization: Bearer` header.

```javascript
async function getConversationArchives(userId) {
  const response = await fetch(
    `https://api.zoom.us/v2/users/${userId}/conversation_archive`,
    {
      headers: { 'Authorization': `Bearer ${accessToken}` }
    }
  );
  
  return response.json();
}
```